A contractor joining a project wants to add a new component and asks what she must write so an automated checker knows which inputs are valid, which states to show, and what must always be true on screen.

In the Verifiable React sample from Anthropic's anthropics/cwc-workshops repository, each component or feature registers a VerifiableUnit. The specs sit in `src/verify/specs/`, with one `.verify.ts` file per unit. A unit has three parts. The first is a Zod schema for its props. The second is a set of fixtures, which are named, reproducible render configurations; a fixture can include optional imperative `act()` steps that drive interaction. The third is a set of invariants, which are predicates that must hold over the mounted DOM. Her new component would get its own spec file declaring all three.